A developer who grants an extra tool through `agent_with_overrides` in a multiagent session might expect every participating agent to receive it. In the Claude Managed Agents beta, the change covers only the coordinator and the copies of it declared as `{type: "self"}`. The remaining agents continue with the configuration they were created with, whatever the session overrides. Those unaffected participants are the roster agents referenced by ID.